The financial misconduct sources checklist is one of the templates in the internal-investigation skill of the employment-legal plugin, in Anthropic's claude-for-legal repository. Its records include the subject's expense reports for the relevant period, approval records, vendor and contractor contracts, invoices and payment records, AP (accounts payable) and GL (general ledger) entries for relevant accounts, system access audit logs, and prior audits or reviews covering the period. It also lists email and messaging review of the subject, approvers and counterparties, plus interviews of the subject, the approvers and, if accessible, counterparties or vendors.